**Q: Agent Skills only come in two flavors, per-project and per-user, correct? We were hoping an admin could roll some out to the whole company.**

Those two are the common scopes, not the only ones. Most locally-running agents scan at least the project-level scope (relative to the working directory) and the user-level scope (relative to the home directory), but an agent that supports Agent Skills can have other scopes as well.

Organization-wide skills deployed by an admin are one example, and they match what you describe. Skills bundled with the agent itself are another. No single list of scopes suits every agent: the right set depends on your agent's deployment model, so choose scopes according to how your agent is deployed.